**What an administrator's search decision does to a session**

Turning search off for a whole organization does not end a Claude Managed Agents session (beta header `managed-agents-2026-04-01`); the agent receives an error result for its `web_search` calls and the session goes on. Limiting search to certain domains is gentler: calls still work, but the agent sees only the overlap between what the organization permits and what its own `allowed_domains` or `blocked_domains` permits. Both controls are found on the Capabilities page of the Claude Console.